The EULER plugin, a partner program tool for Claude, is described in its Claude marketplace listing as giving instant actions and answers in four areas: deals, commissions, onboarding and partner performance. The listing adds that no dashboard is required for this. Its wording is "instant actions and answers on deals, commissions, onboarding, and partner performance, no dashboard required," and that claim is the listing's own.